An artifact that comes out differently each time cannot be verified, and according to the Claude Code Migration Kit that is what happens when agents read files and report what each one imports. To get a dependency map that can be checked, the kit has Claude write a deterministic parser for imports, include directives or build files, with every edge written on its own line. This requirement comes from `prompts/01-dependency-map.md`.